`syncClaudeAiSkills`, `syncClaudeAiPlugins` and `disableClaudeAiConnectors` are the Claude Code managed settings that opt out of a change in Claude Desktop v20.24353.0 (2027-01-05). For third-party (3P) deployments, that release added Claude Desktop's skills, its plugins and, without the Enterprise Admin Console, most remote connectors to Claude Code 2.1.359 in the terminal, on the same cloud account or gateway. The opt-out values are:

```
"syncClaudeAiSkills": false,
"syncClaudeAiPlugins": false,
"disableClaudeAiConnectors": true
```

A first managed setting can turn off other policies, so an administrator adding one should follow the guide "Add a key to Claude Code managed settings".